**Timeline: the early months of an organization on Claude Platform on AWS**

This fictional diary follows a small team that calls Claude through its AWS account.

**Day one.** The organization is new, so it lands on the Start tier. A usage tier is a fixed step that pairs a set of rate limits with a monthly spend cap. The team looks for a way to buy credits and finds none. Claude Consumption Units (CCUs) merely denominate usage, with no balance and no commitment behind them.

**First week.** The Claude Console **Rate limits** page carries a **Custom tier** badge. It signals no special arrangement. Every organization on Claude Platform on AWS sees that badge, whichever tier it is really on.

**First invoice.** Usage has been metered hourly through AWS Marketplace, and the charge appears on the AWS bill after the month has ended. Paid invoices matter, because a history of them can move an organization up a tier automatically.

**A launch is planned.** The team adds a third constraint to its list beside rate limits and the spend cap: ramp limits, which restrict the pace at which the organization's token usage on a model can grow.

**A busy month.** On the 24th, usage for the calendar month reaches the Start tier's cap, and API requests return HTTP 429. The Build and Scale tiers have caps that work the same way. Retrying would not succeed before 00:00 UTC on the first of the next month, so the team asks for a higher tier instead of waiting for an automatic move.

**After the move.** Requests succeed again. Rate limits and the spend cap have both risen, since one step raises the two together. The badge still reads **Custom tier**.